**Q: Which part of the Claude for Manufacturing plugin is meant to run on a schedule?**

A: Only Chain 3, the chain behind the morning production report. In the Claude for Manufacturing plugin, published in Anthropic's claude-plugins-official repository on GitHub, it is the single scheduled chain. Its job is to rewrite the morning report overnight, so that the report exists before anyone asks for it. The plugin's scheduling document, `shared/scheduling.md`, calls this the plugin's clearest demonstration of its own concept. "Scheduled" describes the intended cadence only. The plugin cannot start the run itself, so the plant has to supply whatever triggers the Claude session.